Vaults in Claude Managed Agents (beta) are collections of credentials that a developer registers once and afterwards refers to by ID. They supply authentication for an agent's Model Context Protocol (MCP) servers. The IDs are passed when a session is created, in the `vault_ids` parameter. Some SDKs spell the parameter differently: `vaultIds` in Java, `vaultIDs` in PHP, `VaultIds` in C#, and `VaultIDs` in Go.